**Q: I'm new to Anthropic's teacher skills. Where does the lesson differentiation skill get its approach for math?**

It comes from `references/math.md`, a file inside the `k12-lesson-differentiation` skill in Anthropic's k12-teacher-skills GitHub repository, at `plugin/skills/k12-lesson-differentiation/references/math.md`. The skill adapts an existing lesson into tiered versions for students below, at and above proficiency level, and it loads this file when the subject is math. The file holds the math differentiation pedagogy, including eight differentiation rules. Claude is told to use the whole set each time: "Apply all eight rules to every differentiated lesson." The first three rules cover output structure (R1), standard scope preservation (R2) and teaching up via a named prerequisite (R3).